A first-year analyst at a boutique investment bank needs an estimate of what a retailer is worth, with the long-run value tied to how similar companies trade. Anthropic's GitHub repository anthropics/financial-services has a slash command for this in its financial-analysis vertical plugin, defined in `commands/dcf.md`. DCF stands for discounted cash flow, a method that values a company from its projected cash flows. The file opens with this header:

```
---
description: Build a DCF valuation model with comps-informed terminal multiples
argument-hint: "[company name or ticker]"
---
```

The analyst supplies the retailer's name or ticker as the argument, and the command tells Claude to use it. If she runs the command with no argument, Claude is instructed to ask, "What company would you like to value?" The repository's README says its outputs are drafts for review by a qualified professional.